**Lab exercise: read two requests and predict what is cached**

Both calls below use the Claude API through the TypeScript SDK (`@anthropic-ai/sdk`) with Claude Opus 5.6, and both enable prompt caching. Study them before reading the answers.

```typescript
// Request A
const a = await client.messages.create({
  model: "claude-opus-5-6",
  max_tokens: 16000,
  cache_control: { type: "ephemeral" },
  system: "You are an expert on this large document...",
  messages: [{ role: "user", content: "Summarize the key points" }],
});

// Request B
const b = await client.messages.create({
  model: "claude-opus-5-6",
  max_tokens: 16000,
  system: [
    {
      type: "text",
      text: "You are an expert on this large document...",
      cache_control: { type: "ephemeral", ttl: "1h" },
    },
  ],
  messages: [{ role: "user", content: "Summarize the key points" }],
});
```

**Task 1: name each pattern.** A is automatic caching and B is manual caching. The word `"ephemeral"` gives no clue, because both patterns use `type: "ephemeral"`. Position is the clue: A has the field beside `model`, `max_tokens`, `system` and `messages`, while B has it inside a content block.

**Task 2: say who picks the block.** In A the developer marks nothing, and the last cacheable block in the request is the one that is cached. In B the developer has marked the system text block by hand.

**Task 3: explain the two shapes of `system`.** A passes a plain string, since its caching field lives elsewhere. B passes an array of `{ type: "text", text, cache_control }` blocks, which gives the marker a block to sit on.

**Task 4: find the one-hour request.** That is B. It is the complete TypeScript pattern for keeping a system prompt cached for an hour, and `ttl: "1h"` sets that time-to-live.